m3-production-planner runs the production planner's work in Infor M3 as a component of the Infor Industry AI for Claude plugin. It identifies which manufacturing orders (MOs) are at risk and why, with the causes being material, semi-finished goods, competing MOs or capacity. For each one, the component offers options to fix it.